**Q: What is the Tomba MCP Server?**

Tomba MCP Server is a plugin listed in the Claude marketplace, at claude.com/marketplace/plugins/tomba-mcp-server. Its one-line description there reads "MCP server for Tomba email finder and verification API." In other words, it is a server that connects to the Tomba.io API and makes Tomba's functions available as tools, along with resources and prompts. The listing says those tools cover finding and verifying email addresses, enriching contact information, and discovering phone numbers. Two of the tool names, `email_finder` and `email_verifier`, match the finder and verification roles in the plugin's description. The marketplace page also carries an "Add to Claude" link.